Claude Models on Google Cloud comes in an Anthropic managed offering and a Google managed offering, and fine-grained tool streaming is supported in both. Through the Messages API, the feature streams a tool's input while Claude writes it, without server-side buffering or JSON validation. Support covers all models, and the unvalidated fragments may form partial or invalid JSON.